Priyanka administers a software company's Claude Enterprise plan. Finance has asked her to keep engineers off one expensive model in Claude Code, and so far her only tool has been a pinned chat message asking people not to pick it. Half the team never read it.

The fit is organization model restrictions. On Claude Enterprise plans, an organization admin limits the models members can run by turning off individual models in the claude.ai admin console. Priyanka opens the console, disables the model in question, and the request becomes an actual block.

She also needs to check what her engineers have installed, because Claude Code must be at v2.1.187 or later for organization model restrictions. The control is specific to the Enterprise plan, so an admin on a different plan has to take another route, namely the `availableModels` list in managed settings.